**Q: canva-creator stages, in order?**

There are five, run one after another, and each is gated by the business owner's approval. The canva-creator skill in Anthropic's small-business plugin starts from an approved content brief and lays out the flow like this:

```
brief → calendar → asset inventory → Canva designs → copy → HubSpot staging
```

The brief is the input and does not count as a stage. Stage 1 is the posting calendar, Stage 2 is the asset inventory, Stage 3 produces the Canva designs, Stage 4 produces the copy, and Stage 5 stages the social posts in HubSpot. Claude does not move past a stage until the owner has approved it.